**Q: Our company buys Claude through a cloud provider, not directly from Anthropic. Can the Claude apps gateway send model requests there, or is it Anthropic-only?**

It can send them to a cloud provider. In the Claude apps gateway's `gateway.yaml`, the `upstreams` section determines where inference goes, and it is one of the five required sections. The supported destinations are:

- Anthropic
- Amazon Bedrock
- Claude Platform on AWS
- Claude Models on Google Cloud (Anthropic managed)
- Google Cloud's Agent Platform
- Microsoft Foundry

Whichever of these you use, including Anthropic directly, you declare it under `upstreams`, because every `gateway.yaml` needs that section.